`event_deltas%5B%5D=agent.message` is a query string that requests live previews of agent text from Claude Managed Agents (beta). Appended to the session-level stream endpoint, it looks like this:

```text
GET /v1/sessions/{session_id}/events/stream?event_deltas%5B%5D=agent.message
```

The parameter's name is `event_deltas[]`, and `%5B%5D` is its pair of brackets in percent-encoded form. Either spelling works. The literal one needs care on a command line: `[]` is a shell glob pattern, so a URL that contains it must be quoted when the request is built in a shell.